A small studio that runs online yoga classes wants its custom app to keep the instructor's camera featured, let the host pick a microphone, and put a schedule on everyone's screen. The developer, Lena, needs to know where each of these lives.

The Zoom Meeting SDK has three cross-platform media controllers, all reached from the meeting service, as listed in the Zoom plugin's singleton hierarchy guide in anthropics/knowledge-work-plugins.

`IMeetingVideoController`, from `GetMeetingVideoController()`, covers video on/off, spotlight, pin and virtual background, so featuring the instructor belongs there. `IMeetingAudioController`, from `GetMeetingAudioController()`, handles mute/unmute, VoIP and audio device selection. `IMeetingShareController`, from `GetMeetingShareController()`, handles screen or app sharing and share settings.

```cpp
IMeetingVideoController* videoCtrl = meetingService->GetMeetingVideoController();
IMeetingAudioController* audioCtrl = meetingService->GetMeetingAudioController();
IMeetingShareController* shareCtrl = meetingService->GetMeetingShareController();
```

Being cross-platform, these three sit in the guide's group for all platforms, apart from the Windows-only controllers.